Customer-owned bucket and key setups for Enterprise Frontier Safeguards (EFS) start with a request, not with resource creation, on Claude Platform on AWS and Claude Models on Google Cloud (Anthropic managed). The company that offers EFS asks its Anthropic account team for the setup steps. Until that has happened, the customer creates nothing: no bucket, no key, and nothing else for the setup. Getting the steps is the offering company's job.